The firmware team at a greenhouse-sensor maker has separate reviewer and test-writing agents, and a script that shuttles work between them. They want one lead to do the handing-off.

A Claude Managed Agents (beta) coordinator replaces the script. Its `multiagent` block lists the roster, and its `system` prompt says whom to delegate to and when to start a workflow run. In Python:

```python
orchestrator = client.beta.agents.create(
    name="Firmware lead",
    model="claude-opus-5-6",
    system="Delegate code review to the reviewer and test writing to the test agent. For a change across many files, start a workflow run that reviews them in parallel.",
    tools=[{"type": "agent_toolset_20260401",
            "default_config": {"permission_policy": {"type": "auto"}},
            "configs": [{"name": n, "enabled": False} for n in ("web_fetch", "web_search")]}],
    multiagent={
        "type": "multiagent_20261001",
        "subagents": {
            "type": "enabled",
            "predefined_agents": [
                reviewer.id,
                {"type": "agent", "id": test_writer.id, "version": 4},
                {"type": "self"},
            ],
            "inline_agents": {"type": "disabled"},
        },
        "workflows": {"type": "enabled", "predefined_agents": [reviewer.id],
                      "inline_agents": {"type": "disabled"}},
    },
)
```

The three entries are the reviewer's latest version, version 4 of the test writer, and copies of the coordinator. Disabling `inline_agents` keeps delegation to listed agents. Give the session a budget because workflows are on. Amazon Bedrock accepts only the older `coordinator` type.